A three-person team behind a recipe app has a slow search page, a tangled module that needs reorganizing, and a security review nobody has done. They have no senior specialist to spare for any of it.

Anthropic's article on the key benefits of agentic coding says such work can be delegated to AI coding agents. It names complex refactoring, performance optimization and security audits as tasks that typically require senior expertise. The reason it gives is resilience: agentic systems such as Claude Code evaluate results and adjust strategy when an approach fails, which lets developers tackle problems where the solution path isn't obvious. The article keeps the developer in the loop. The agent does the delegated work while the developer reviews and guides the approach.